**Avoiding a hand-written second call when Claude Fable 5.2 declines**

*When `claude-fable-5-2` turns down a request on policy grounds, I was going to catch it and send the same thing to another model myself. Is there a built-in way?*

There is: server-side refusal fallbacks, a beta feature of the Claude API. Add the `fallbacks` parameter to the request, and on a policy decline the API re-runs that same request on the fallback model within the same call. You must opt in. Leave `fallbacks` off and a refused request simply stops. The recommendation is to include it by default in `claude-fable-5-2` code.

It needs a beta such as `server-side-fallback-2026-07-01`. The Batches API rejects the parameter, it is unavailable on Amazon Bedrock, Vertex AI and Microsoft Foundry, and it isn't listed for Claude Platform on AWS.